**How a tap-mode recording ends without a second tap**

A tap-mode recording in Claude Code voice dictation normally runs from one tap of the dictation key to the next, but it can also end in other ways. Sending the prompt stops it, and so does editing the prompt. It also stops by itself at either of two time limits: after 60 seconds with no recognized words, or after 10 minutes in total.